**Anthropic account team: a conversation to have during the EFS beta**

Your Anthropic account team is the party to talk to before you attach a customer's bucket or register their key during the Enterprise Frontier Safeguards (EFS) beta on Claude Platform. The reason is delivery. The attach can affect whether Transcripts and Safety Cases arrive in your organization's buckets, and that includes your own bucket. Separately, read up on what your customer can see before you connect their bucket.